An MCP tunnel install in Claude Enterprise uses one of three certificate options, and they differ in what you leave to the setup component of the tunnel stack, the software you deploy for the tunnel. A setup token leaves it everything in the initial certificate work: it creates and adds the certificate authority (CA), then issues and renews the server certificate. "Your own CA" leaves it only the server certificate, since you create the CA and an Owner adds it in claude.ai. "Your own server certificate" leaves it neither job.